**I've built plenty of iOS apps, but my Zoom Video SDK participant list and video tiles keep drifting out of step with the session. How should I be modeling state?**

The partner-built Zoom plugin in Anthropic's knowledge-work-plugins repository covers this in its Video SDK iOS preflight runbook, which gives three pieces of advice on event and state handling. Keep participant state keyed by user/session IDs. Reconcile subscribe and unsubscribe transitions for all three stream kinds: video, audio and share. Finally, treat reconnect events and device-change events as first-class state transitions, handled as part of the state model alongside the other session events. Compare your app with each of these three points before debugging more deeply.